**Runbook: merging two Claude Enterprise groups after a reorganization**

Two teams have combined, and their groups in Claude Enterprise (claude.ai) should become one. This runbook keeps group A under a new name, moves group B's people into it, and deletes B through Anthropic's Admin API.

**Key.** Use an Enterprise Admin API key with `read:rbac_groups` for the group `GET` calls and `write:rbac_groups` for the group `POST` and `DELETE` calls. Step 3 reads members, which takes `read:members`.

1. **Inspect both groups.** `GET /v1/organizations/rbac_groups` lists groups, and `GET /v1/organizations/rbac_groups/{rbac_group_id}` reads one. Each shows the attached custom roles, so compare A with B before moving anyone.
2. **Read B's membership** with `GET /v1/organizations/rbac_groups/{rbac_group_id}/members`.
3. **Identify people if needed.** `GET /v1/organizations/users/{user_id}` fetches one member. `GET /v1/organizations/users` lists members or finds one by email.
4. **Add each person to A** with `POST /v1/organizations/rbac_groups/{rbac_group_id}/members`, using A's ID.
5. **Drop anyone who should not be in A** with `DELETE /v1/organizations/rbac_groups/{rbac_group_id}/members/{user_id}`.
6. **Rename A** with `POST /v1/organizations/rbac_groups/{rbac_group_id}`. Include the ID, because a `POST` to the bare collection creates a new group.
7. **Delete B** with `DELETE /v1/organizations/rbac_groups/{rbac_group_id}`.

**Caution.** Step 5 takes a person out of one group. `DELETE /v1/organizations/users/{user_id}` is a different call that removes the member from the organization. The merge does not use it, nor the other member writes: `POST /v1/organizations/users/{user_id}` for role changes and the beta `POST /v1/organizations/users/{user_id}/sign_out`, which signs a member out everywhere while keeping them in the organization.